Windsurf, the AI coding platform that pairs an IDE with the Cascade agent, grew quickly after its launch. Anthropic's case study on the company reports 10,000 users within two days, with the count climbing into the hundreds of thousands by the end of week two. The study attributes this early adoption to Windsurf's integration of Claude.